**Removing a saved effort level**

A level you saved for some other model in Claude Code is changed or deleted by editing that model's entry under `modelSettings` in your settings file. For the model that is active right now, a slash command does the job. It wipes that model's saved level only, without altering entries for other models or a top-level `effortLevel` key. The command is `/effort auto`.